# Troubleshooting skill discovery with the MCP Skills extension

These entries apply to clients, hosts and servers that use `io.modelcontextprotocol/skills`, the Model Context Protocol (MCP) extension for serving skills (directories with a `SKILL.md` file and optional supporting files).

**The server implements `skills/list`, but no client ever calls it.**
Check the server's declaration in `server/discover`. Clients issue `skills/list` and `skills/get` only after they have seen the server declare the extension. The obligation also runs the other way: once the extension is declared, the server MUST implement both methods, and it serves skill files through `resources/read`.

**The client shows only some of the skills.**
Look for `nextCursor` in the response. `skills/list` supports pagination and caching, and a response that contains `nextCursor` has a next page. The client retrieves it by repeating the request with that value as `params.cursor`.

**Directory reading appears to be unavailable.**
Support for `resources/directory/read` is indicated by the optional `directoryRead` setting, whose default is `false`. The declaration below therefore means that Skills are supported and directory reading is not:

```json
{"io.modelcontextprotocol/skills": {}}
```

A server that supports directory reading sets `"directoryRead": true` inside that object.

**One skill overwrites another in the host, or an approval applies to the wrong skill.**
Check whether the host keys its records by skill name or by URI alone. Names are labels and are not guaranteed to be unique. The identity of a skill is the originating server's identity combined with the skill URI, and hosts MUST preserve both in registries, approvals and caches.